**Building a preflight check for Message Batch requests in Python**

Claude's Message Batches API accepts most Messages API features, including vision, tool use and prompt caching, but a few settings are off limits. When request parameters come from code shared with non-batch calls, a small guard can catch those settings before submission. This helper uses the Anthropic Python SDK:

```python
from anthropic.types.message_create_params import MessageCreateParamsNonStreaming
from anthropic.types.messages.batch_create_params import Request

NOT_IN_BATCHES = ("stream", "speed", "fallbacks")

def to_batch_request(custom_id, options):
    for name in NOT_IN_BATCHES:
        if name in options:
            raise ValueError(f"{custom_id}: a batch request can't set {name}")
    if options.get("max_tokens") == 0:
        raise ValueError(f"{custom_id}: max_tokens can't be 0 in a batch")
    return Request(
        custom_id=custom_id,
        params=MessageCreateParamsNonStreaming(**options),
    )

entry = to_batch_request("request-1", {
    "model": "claude-opus-5-6",
    "max_tokens": 16000,
    "messages": [{"role": "user", "content": "Summarize climate change impacts"}],
})
```

The loop covers the three parameters that a batch request may not set, and the second test covers the forbidden value `max_tokens: 0`.

What the function returns is one element of the batch's `requests` list. `Request` pairs a `custom_id`, which is a label chosen by the caller, with `params`, the Messages API parameters for that request. The two types come from different modules: `Request` from `anthropic.types.messages.batch_create_params`, and `MessageCreateParamsNonStreaming` from `anthropic.types.message_create_params`.

One restriction is not covered by the helper. Async tools are unavailable in batches, which means no wait tool and no `status` on a `tool_result`. Requests that use tools need a separate check for both.